**Labeling a Workspace with your own key-value pairs**

Custom labels, such as an owning team or a project name, can be placed on a Workspace when it is created through the Claude API. Each label pairs a string key with a string value. A key like `project` is acceptable, but `anthropic-project` is not, because keys starting with `anthropic` are disallowed. Labels are optional, and on `POST /v1/organizations/workspaces` they are passed in the `tags` parameter.

```json
{"name": "Search", "tags": {"project": "search"}}
```